**Case files: five authentication puzzles for Claude Managed Agents vault credentials**

Each case describes a service that an agent must reach during a Claude Managed Agents session (beta). The verdict names the setting to use on a credential in a vault, which is the collection of credentials associated with an end user.

*Case 1. An MCP server accepts a personal access token that stays fixed.*
Verdict: `static_bearer`. Its `auth` object carries `type`, `mcp_server_url` and `token`, and no refresh flow is involved.

*Case 2. An MCP server is protected by OAuth, and the agent should call it under its own identity.*
Verdict: `wag`, which stands for workload authorization grants. You store no token, and the agent acts as itself instead of as a user.

*Case 3. An MCP server uses OAuth 2.0, and the client is public.*
Verdict: `mcp_oauth`. If you supply a `refresh` block, set `refresh.token_endpoint_auth.type` to `none`.

*Case 4. The server is the same kind, but the refresh call needs a client secret.*
Verdict: `mcp_oauth` again. Choose `client_secret_basic` to send the secret through HTTP Basic authentication, or `client_secret_post` to send it in the POST body.

The credentials in these four cases are all keyed by `mcp_server_url`. When the agent connects to a server at that URL at session runtime, the token is injected automatically.

*Case 5. A CLI reads its key from an environment variable and contacts domains that nobody can list ahead of time.*
Verdict: `environment_variable` with `networking` set to `"type": "unrestricted"`, provided the client sends the secret verbatim and the sandbox isn't self-hosted. Where hosts are known, `"type": "limited"` with `allowed_hosts` is strongly recommended, since the key then never reaches unauthorized hosts. Either way, the environment level must also allow the domain.